`keep` in a `clear_thinking_20251015` edit works as a dial between prompt cache performance and room in the context window. While thinking blocks stay in context, the Claude API preserves the prompt cache, so requests can get cache hits and input token costs go down. When thinking blocks are cleared, context space is saved, but the cache is invalidated at the point where the clearing occurs. Set `keep` according to which of the two matters more. The strategy is part of context editing, in beta with the header `context-management-2025-06-27`.